**`session.status_idle` needs a second check (Claude Managed Agents)**

`session.status_idle` is an event on the stream of a Claude Managed Agents session, which is one run of a hosted agent. Its arrival does not settle whether the client should stop reading. The accompanying `stop_reason` does:

| `stop_reason` | What the event loop does |
|---|---|
| `requires_action` | keeps looping |
| any other value | exits |

The second row covers the terminal reasons and also `budget_reached`, which ends the loop even though the session can later be resumed.